Hana's market research agent pulls in long web pages, and one sprawling product catalog can fill much of the conversation's context. She wants each page's text held to a manageable size. Her agent also retrieves annual reports published as PDFs.

The Claude API's web fetch tool has a cap for page text. In the beta Messages endpoint, `web_fetch_20250910` accepts an optional `max_content_tokens` number, with a minimum of 1. It sets the maximum number of tokens used by including web page text content in the context.

```json
{
  "type": "web_fetch_20250910",
  "name": "web_fetch",
  "max_content_tokens": 20000
}
```

Two caveats matter for Hana. The limit is approximate, so 20,000 is not an exact cutoff. It also does not apply to binary content such as PDFs, which means her annual reports are not limited by this setting.